**A spreadsheet of security checks at a podcast-editing startup**

For a year, the backend developer of a podcast-editing app has tracked the company's security checks in a spreadsheet with one column for status and another for explanations. She wants that record to sit with the organization's Claude settings instead.

Security posture attestations fit this goal. An attestation, made on the Security posture page in claude.ai, records how an organization stands on a security control. Anthropic stores the latest attestation for a control and splits it into two parts. One part is the fields, which are details such as the control, the value and the time of attesting. The other part is the comment, the written answer saved with the attestation. Her status column corresponds to the value among the fields, and her explanation column corresponds to the comment.